**Claude Duet model choice: a comparison by plan**

Two separate questions arise for someone who wants to select a model for Claude Duet. The first is whether the choice is offered at all, and the second is which models appear. Anthropic's Claude changelog addressed both on December 21, 2026.

| Plan | Can the user choose a model and effort level? |
|---|---|
| Pro | Yes |
| Max | Yes |
| Ultra | Yes |
| Team | Yes, when the organization's settings allow it |

Team is the only one of the four plans whose availability carries a condition. A Pro, Max, or Ultra user has the choice as part of the plan, while a Team user has it where the organization permits it.

The second question has a different answer. According to the changelog, "The models you see depend on your plan and your organization's settings." Having the ability to choose therefore does not mean that every user is offered an identical set of models.

That point matters when reading the picture that accompanied the December 21, 2026 entry. It showed the Claude Duet settings with Opus 5.6 as the value for Model and Default as the value for Effort. The image displayed one configuration, whereas the models visible to a particular user are determined by that user's plan and organization settings.